**Can I count on the Zoom plugin's router to give the same answer if I send the same prompt twice?**

Yes, that is the stated expectation. The `zoom-general` routing reference in the partner-built Zoom plugin (anthropics/knowledge-work-plugins) says routing should be deterministic for the same normalized prompt, so an identical normalized prompt should produce an identical routing decision. The reference's TypeScript example fits this: `detectSignals` lowercases the query and checks it for fixed keywords, and the primary skill is then chosen by an ordered series of conditions on those signals. The keyword matching relies on these lines:

```ts
const hasAny = (q: string, words: string[]): boolean => words.some((w) => q.includes(w));
// inside detectSignals(rawQuery)
const q = rawQuery.toLowerCase();
```